**Q: I have two skill folders on disk. What would declaring them on a Python MCP server look like, and does the folder name decide the URI?**

SEP-2640, the MCP Skills Extension proposal (created 2026-04-23), sketches this in an illustrative server-side Python example of an SDK convenience wrapper. A decorator takes the skill path, and the decorated function returns the directory holding the skill's files:

```python
@server.skill("git-workflow")                 # → skill://git-workflow/SKILL.md
def git_workflow():
    return Path("./skills/git-workflow")

@server.skill("acme/billing/refunds")         # → skill://acme/billing/refunds/SKILL.md
def refunds():
    return Path("./skills/refunds")
```

The decorator's argument determines the URI. In the second declaration the files live in `./skills/refunds`, yet clients see `skill://acme/billing/refunds/SKILL.md`, because `acme/billing/refunds` is the path passed to `@server.skill`. This code comes from non-normative guidance for SDK maintainers and shows one possible wrapper shape.